Planning an experiment with Reels, Stories or carousels on the basis of Instagram Insights data is one of the tasks covered by the Claude marketplace plugin Instagram Insights – Automations.app. Its listing describes nine read-only skills for reporting and experiments, and the skill that handles this Insights-grounded experiment planning is `instagram-content-experiments`.